"Why did the number move?" is the question a financial analyst hears from her CFO after every close. She can show that a result differs from what was expected, but splitting the gap into causes and writing it up in words takes her most of a day.

In Claude Cowork, the /variance-analysis skill is built for that question. It decomposes financial variances into drivers, meaning the individual causes behind the difference, and it supplies narrative explanations along with waterfall analysis. The skill belongs to the Finance plugin, which also contains /journal-entry among its eight close-week skills. To use it, she adds the Finance plugin and opens /variance-analysis in Cowork. At a company where an admin manages plugins, the Finance plugin may not be available to her yet. Like other plugin skills, this one is a starting point that she can customize with her own practices.